`x-should-retry: false` on a Claude API response stops the SDK from retrying, and `x-should-retry: true` makes it retry; the SDK follows whichever value the header holds. Only when the header is missing does the default rule apply. That rule retries connection errors, timeouts, and the statuses 408, 409, 429, and 500 and above. One exception concerns the Go SDK, which retries some create methods in fewer cases.